A developer is preparing a meeting-notes assistant on Azure and filling in a project overview. One line asks which special data handling options the model platform offers, and the developer has been hunting for the answer among the deployment settings.

Claude in Microsoft Foundry has two data handling arrangements, and customers obtain them by request. The first, Legacy zero data retention (Legacy ZDR), is open to eligible customers who ask for it, and Anthropic must approve. The second, HIPAA readiness, is intended for organizations that handle protected health information (PHI). Claude in Microsoft Foundry counts as an eligible service for it when the organization meets the requirements.

The accurate entry for the overview names both arrangements along with their conditions: eligibility, a request, and Anthropic's approval for Legacy ZDR, and meeting the requirements for HIPAA readiness.